Better output quality and, in some cases, faster completion are the two gains from letting several agents work in parallel, each holding a context that is isolated from the others. Claude Managed Agents offers this inside a single session: one agent coordinates with the rest to get a complex piece of work done. The feature is called multiagent orchestration, and it is part of the Managed Agents beta.